**Choosing a request for the Figma plugin in Claude Code**

According to its marketplace listing, the Figma plugin for Claude Code gives access to design context, extracts component information, retrieves design tokens, and translates designs into production-ready code with pixel-perfect fidelity. The right request depends on the task at hand.

**A design needs to become code.** Share the Figma URL and ask Claude to implement the design. This is the basic way to use the plugin, and the listing words the prompt as follows:

```
Implement this Figma design: [paste Figma URL]
```

**The team's conventions need to be captured.** Use `/create-design-system-rules`, which generates custom guidelines encoding the development conventions a team follows. For a React codebase, the listing gives this example prompt:

```
Create design system rules for my React project
```

**A component exists in both Figma and the codebase.** Use `/code-connect-components`. It establishes the mapping between a Figma component and the code that implements it. With a button as the example, the listing's prompt reads:

```
Connect my Button component to its Figma counterpart
```

**Only the color values are wanted.** Ask for them directly, as in another of the listing's examples:

```
Extract the color variables from this design file
```

The four cases differ in their outcome: the first yields implemented code, the second yields guidelines, the third yields component mappings, and the fourth yields variables extracted from the design file.